**`environment.secretName`, `tls.secretName` and `tls.caConfigMap`**

These three values of the `cma-sandboxes` Helm chart (anthropics/anthropic-cli) name objects that must already be in the target namespace:

- `environment.secretName`: the environment Secret.
- `tls.secretName`: the dispatcher's TLS Secret.
- `tls.caConfigMap`: the CA (certificate authority) ConfigMap.

The chart creates none of the three objects. No value of the chart holds the environment key or a private key.